**Q: How does `resume` in the openshell-policy quickstart know which work item to free?**

It uses the session's id. In Anthropic's openshell-policy reference for running Claude Managed Agents sessions in NVIDIA OpenShell sandboxes, `resume` frees a session's work item by the session id, and that id matched the work id in testing. The quickstart's `ARCHITECTURE.md` is explicit that the match is "an observation, not a documented contract," and lists it as an open point. The real id is already available: the poller hands it to `on-work.sh` as `ANTHROPIC_WORK_ID`. Recording that value with each dispatch and each refusal would, the document says, remove the assumption that the two ids are the same.